**Excluding a claude.ai plugin from one project**

Sometimes a plugin enabled on claude.ai should stay out of a particular project's Claude Code terminal sessions. Use the project's committed settings file, `.claude/settings.json`, which reaches everyone who clones the repository, and give the plugin's synced id a value of `false`:

```json
{
  "enabledPlugins": {
    "<name>@synced": false
  }
}
```

This is the same key that `claude plugin disable <name>@synced` saves at user level. An organization-required plugin is exempt from being switched off.